From creation to its end, a dream in Claude Managed Agents (a research-preview job that curates agent memory) is labeled by its stage. Once created and queued, it is `pending`. While the pipeline processes the inputs, it is `running`. A successful finish makes it `completed`, with the new memory store in `outputs`; an error makes it `failed`; and a cancellation makes it `canceled`. These five labels are the values of the `status` field, which C# and Go spell `Status`.